**Q: My Claude Code cloud session has a few repos in it, and I keep losing track of which one a change belongs to. Has that gotten any better?**

It improved in Claude Code 2.1.334. In Claude Code on the web, cloud sessions with several repositories now have a Changes pane that names the repository and can switch it. Diff comments now usually tell Claude which repository they concern; note that this is "usually", not always. The same release also tidied a list for admins: in admin settings, the Default environment list groups environments under two headings, Anthropic-hosted and Self-hosted.